**Questions and answers on AGRI field work and catalogs with Claude**

*What is AGRI?*
It is a cloud farm-management platform. Its users are agricultural operations across Latin America, which rely on it to centralize payroll, warehouse, irrigation, harvest, labor tasks and costs. Labor tasks are also called faenas. The connector agri-mcp.tcit.cl links Claude to the platform.

*What can Claude do with tasks?*
Through the connector, Claude can both review and create tasks, and this applies to labor tasks as well as machinery tasks. It can also confirm the daily work of crews.

*Does it cover harvest and irrigation?*
Yes. Claude can register harvest tags and irrigation records in AGRI.

*Which catalogs can Claude maintain?*
The connector covers AGRI's catalogs of employees, products, providers, paddocks, warehouses, cost centers and task types.

*Which tools add entries to those catalogs?*
New people and suppliers are added with `agri_create_employees` and `agri_create_providers`. Places are added with `agri_create_paddocks` and `agri_create_warehouses`. The other three tools are `agri_create_products`, `agri_create_cost_centers` and `agri_create_task_types`.

*Can catalog work and field work be requested together?*
Both are handled by the same connector. A user could, for instance, ask Claude to add a new employee and a new task type to the catalogs and then to create the day's labor tasks.